**Worked example: one TypeScript calculator, two deployment targets**

A developer has a TypeScript assistant that answers arithmetic questions with Claude Opus 5.6. It uses the SDK tool runner, a beta helper that runs tools when Claude calls them. `calculateSumTool` is defined with the SDK helpers in the elided lines.

```typescript
const client = new Anthropic();
// ...
const runner = client.beta.messages.toolRunner({
  model: "claude-opus-5-6",
  max_tokens: 1024,
  messages: [{ role: "user", content: "What is 15 + 27?" }],
  tools: [calculateSumTool]
});

console.log(await runner);
```

**Target A is Microsoft Foundry.** This design uses the Messages API, which Microsoft Foundry supports with the tool runner in beta for all models. The same holds for Amazon Bedrock, Amazon Bedrock (bedrock-runtime), Claude Models on Google Cloud (Anthropic managed) and Claude Models on Google Cloud (Google managed). None of those five platforms lists tool runner support for Managed Agents; only the Claude API and Claude Platform on AWS do.

**Target B is a Managed Agents session on the Claude API.** Responsibilities shift here. The agent loop is run by the session, and the SDK's session tool runner executes the developer's sum tool for the session's custom tool calls. TypeScript qualifies, since the session tool runner is in the TypeScript, Python and Go SDKs. This support is also beta.

**Decisions left to the developer.** The sum tool has to be defined, which means specifying its schema, writing an effective description, and controlling when Claude calls it. If the assistant gains more tools, parallel tool use becomes relevant: Claude's parallel tool calls can be turned on or turned off.